Minified code from the `@modelcontextprotocol/ext-apps` browser build contains many `$…` sequences, and JavaScript's `String.replace` interprets such sequences whenever the replacement is a plain string. For that reason the bundle should not be passed directly when it is swapped into an MCP-app widget's HTML in place of the `/*__EXT_APPS_BUNDLE__*/` comment. The `build-mcp-app` skill in Anthropic's mcp-server-dev plugin passes a function that returns the bundle instead, the replacer form shown here:

```ts
.replace("/*__EXT_APPS_BUNDLE__*/", () => bundle);
```